**Telling a charity from a city office**

Rafael's firm resells Claude access to a mixed set of clients: a logistics company, a food bank and a municipal transit office. He planned to invent his own labels for these kinds of client when registering them with the Claude API.

There is already a field for it. In a Claude API user profile, the record of an entity a platform serves, `external_user_details.entity_type` says what kind of entity the profile represents. It takes one of four values: `individual`, `business`, `non_profit` or `government`. The logistics company is `business`, the transit office is `government`, and the food bank is created with this body on `POST /v1/user_profiles`:

```json
{
  "access_type": "passthrough",
  "external_user_details": { "entity_type": "non_profit" }
}
```

The field is optional, and the legacy `user-profiles-2026-03-24` and `user-profiles-2026-08-18` beta headers do not accept `external_user_details`.